Sorting a target company's contracts by kind is part of the default buy-side review in Anthropic's claude-for-legal tabular-review skill. Each contract gets one of fourteen categories: `msa`, `purchase_order`, `license_in`, `license_out`, `lease`, `services`, `supply`, `distribution`, `nda`, `joint_venture`, `loan`, `guaranty`, `employment` or `other`. The prompt behind the sorting is "What kind of agreement is this?" In the "M&A Diligence — Standard" schema, this is the `classify` column labeled "Agreement Type", whose id is `agreement_type`.